A developer running Claude on Amazon Bedrock may need to know how short a prompt can be and still cache, what happens when caching fails, or what the usage fields are called. For those three questions, the place to look is the prompt caching documentation published by AWS. More generally, a Claude model's minimum cacheable prefix is the same figure on each platform that offers that model.